**Q: What does the report from the legal plugin's /signature-request command contain?**

The skill, in Anthropic's Legal Productivity Plugin (anthropics/knowledge-work-plugins), defines a "Signature Request" report headed by the document title. It opens with document details: the type (such as MSA, NDA, SOW or Amendment), the parties and the page count. Next is a pre-signature check marked PASS or ISSUES FOUND, listing anything that needs attention before sending. A table then records the signing configuration:

```markdown
| Order | Signer | Email | Role |
|---|---|---|---|
| 1 | [Name] | [email] | [Party A Authorized Signatory] |
| 2 | [Name] | [email] | [Party B Authorized Signatory] |
```

The report finishes with CC recipients (name and email), a status line and next steps.